Planning next quarter's usage, an operations analyst at a logistics company needs to estimate how much input each parcel photo adds when it is sent to Claude. He has been guessing from file sizes in kilobytes.

File size is the wrong measure. According to the Claude Academy course on Claude with Google Cloud's Vertex AI, each image counts as tokens, the units in which Claude's input is counted, based on its pixel dimensions: tokens = ⌈width / 28⌉ × ⌈height / 28⌉. The brackets mean that each division is rounded up to a whole number before multiplying. An 800 × 600 photo gives 29 × 22 = 638 tokens, and a 1000 × 1000 photo gives 36 × 36 = 1296 tokens. In Python:

```python
import math

def image_tokens(width, height):
    return math.ceil(width / 28) * math.ceil(height / 28)

print(image_tokens(800, 600))  # 638
```